**Q: Why can't I call `client.organization()` in the Anthropic Rust SDK? I assumed the Admin API came with the crate out of the box.**

It is in the crate, but behind a Cargo feature that is off by default. The `anthropic` crate (public beta) turns on only `rustls`, `log` and `managed-agents` unless told otherwise, and the Admin API needs the `admin` feature:

```sh
cargo add anthropic --features admin
```

With `admin` enabled you get three entry points: `client.organization()`, `client.beta().organization()` and `client.beta().compliance()`. Note that the last two need the feature as well, so `client.beta()` offers them only in a build where `admin` is on.